A systems administrator at a logistics firm updates the managed configuration for the company's third-party (3P) deployment of Claude Desktop, then waits and wonders when open apps will notice. During a rollout week he would like that wait to be as short as possible.

The `configRecheckIntervalMinutes` setting controls it. Added for 3P deployments in Claude Desktop v1.46388.1 on 2026-09-04, it sets how often a running app re-checks its managed configuration for changes. It accepts values from 2 to 30 minutes, so he can set 2 for the fastest checks. Leaving it unset means 10 minutes, where the app previously checked every 30.

He has two ways to deliver the key. A served value applies without a restart, and the key can also be set from device management.